Thomson Reuters set out to teach an agent to use the tools it once offered as standalone software. As of Anthropic's July 2026 article, a single agent had access to hundreds of the company's tools simultaneously. The shift changed how the company evaluates models. CTO Joel Hron put it this way: "Our big test for Claude is to really assess how good it is at making plans and using these tools effectively and correctly."